After inheriting a patent-search helper from a colleague who left, a developer is writing down how each workspace is configured. A handover note says that some workspaces keep a record when Anthropic staff access data, but it doesn't say which ones or whether the record can be switched off.

The note describes Access Transparency, which records Anthropic personnel access to the data that it covers. On Claude Platform it can turn on as a result of other steps, such as turning on Enterprise Frontier Safeguards (EFS, in beta) for a workspace or attaching a customer-managed key. Once Access Transparency is on, it can't be turned off.

To complete the inventory, the developer asks the company's Anthropic account team which organizations and workspaces have Access Transparency.